**No need to repeat earlier details in the same Claude chat**

Pasting the same background into a conversation a second time is unnecessary in Claude, and message length is one of the factors that affect usage limits. If the details appeared earlier in that chat, pointing back to them is enough, for instance by opening with "As mentioned earlier" and continuing from there. This works for every user, whether on Free or a paid plan, because Claude retains context from earlier in the conversation. The capability is Claude's memory within a single chat.